**I clicked New task in Claude Code Desktop and got a little menu saying Local and Cloud. The guide my coworker wrote shows a dialog. What do I do now?**

Choose **Local** if you want the scheduled task to run on your own machine. Instead of the dialog, Claude Code Desktop opens a full-page form titled **New local routine** or **New local scheduled task**. Give it a **Name** that none of your other tasks uses and enter a **Description**. In **Instructions**, write what Claude should do on each run, and use the same box to select the permission mode, the model, and the folder the task runs in. Then pick a **Schedule**. When **Create** is unavailable, hover over it to see what is still missing. Local scheduled tasks need Claude Desktop 1.1.5368 or later.